"Fewer missed appointments" is the result that Wanjiru, an operations consultant, wants to share on LinkedIn after a project with a chain of hair salons. She knows readers will ask: fewer than what, and out of how many? The skill `linkedin-evidence-case-study-post` in the LinkedIn Posts Skills - Automations.app plugin, found on the Claude marketplace, is described as drafting a truthful LinkedIn case study or results post. It works from permission-cleared evidence, that is, material cleared for use.

The listing names three elements of the draft. A baseline is the starting figure for comparison. A denominator is the total against which a result is counted. A bounded conclusion is one stated with its limits. In Wanjiru's post, the baseline answers the first reader question and the denominator answers the second.